**Briefing: Code Review reaches general availability**

Anthropic announced in its changelog that Code Review, which is enabled through Claude Code settings, has left research preview and is now generally available. Two account types are covered: Claude Team organizations and Claude Enterprise organizations. The announcement summarizes the release as reviews that run about 3x faster, with a review level set for each repository.

*Speed.* According to Anthropic, most reviews now finish in 6 to 10 minutes. During research preview a review took about 20 minutes. The 6 to 10 minute range is stated for most reviews, not for every one.

*Findings.* A finding is what Code Review reports about a bug. Anthropic says that the generally available version finds more of the bugs that matter, and that its findings are clear and concise. In a few sentences, a finding states the problem, what triggers it, and the fix.

*Credits.* With the release, Anthropic offered Code Review credits of at least $10,000. The offer is narrower than the availability of Code Review itself: both Team and Enterprise organizations can use Code Review, while the credits are on offer to eligible Claude Enterprise organizations. An eligible organization has to claim them by January 15, 2027, and they expire 30 days after they are claimed. Terms apply to the offer.